**Glossary: tool context terms for agents on the Claude API**

**Context pressure.** Two tool-related things fill an agent's context window: the tool definitions sent with a request, and the `tool_result` blocks that accumulate turn after turn. If a long-running agent has many tools or takes many turns, the window can be exhausted while the task is still unfinished.

**Tool search.** This approach reduces the tool definitions loaded upfront. An agent with 50 tool schemas does not have to place all of them in context at the start. The developer marks those tools with `defer_loading: true` and adds a tool search tool, and Claude discovers definitions on demand. Looking up a tool takes one extra turn, which is a small latency cost for a large drop in baseline context usage.

**Programmatic tool calling.** This approach reduces `tool_result` roundtrips, where a roundtrip is one `tool_use` block from Claude answered by one `tool_result` block. Claude writes a single code block that calls several functions, and Anthropic's code execution sandbox runs it. Five separate roundtrips can become one script that calls all five functions.

**Prompt caching.** This approach reduces the token cost of tool definitions that repeat across requests. It changes the bill on later requests and does not change how many tokens sit in context.

**Context editing.** This approach reduces the old `tool_result` blocks held in the conversation history, removing them once they have served their purpose.

**Baseline context usage.** This term describes the context an agent occupies before results begin to accumulate. Of the four approaches, tool search is the one aimed at it.